`aws bedrock get-trusted-access-program` shows whether an AWS account is ready to opt in to zero data retention (ZDR) for end customers on Amazon Bedrock. After ineligible traffic has left the account, look for the status `eligible`, then opt in:

```bash
aws bedrock get-trusted-access-program \
  --program-identifier anthropic-zdr-platform \
  --region us-east-1

aws bedrock put-trusted-access-program-account-enrollment \
  --program-identifier anthropic-zdr-platform \
  --opt-in enabled \
  --region us-east-1
```

The status `enabled` means the account is opted in. The Amazon Bedrock console offers the same action under **Trusted access programs**: after Anthropic's approval the card shows **Opt in**, which you click and then click again to confirm.